Carlos, a UI engineer, asked Claude to "check whether these screens look right" and had no clear idea what to do with the answer. What he wants is a list of specific departures from the design system, each ranked and paired with a fix.

Claude Cowork has a recommended prompt for this kind of design drift review. After placing screenshots, PR diffs, the tokens file and the component inventory in one folder and giving Claude access in the Claude desktop app, Carlos sends:

```
Review the shipped screens and open PRs in this folder against our design system. For each one, list every place it drifts from our tokens, components, spacing, or interaction patterns, rate the severity, and suggest the system-compliant fix. Skip anything that already matches.
```

The prompt asks for every point of drift per screen or PR, a severity rating and a compliant fix, and it leaves matching items out.